A first test of validated tool arguments in Python needs little code: a client, one user question, and one tool. Below, `claude-opus-5-6` is asked about San Francisco's weather through Anthropic's Python SDK, and the content blocks of the response are printed for inspection.

```python
weather_tool = {
    "name": "get_weather",
    "description": "Get the current weather in a given location",
    "strict": True,
    "input_schema": {
        "type": "object",
        "properties": {
            "location": {"type": "string"},
            "unit": {"type": "string", "enum": ["celsius", "fahrenheit"]},
        },
        "required": ["location"],
        "additionalProperties": False,
    },
}

client = anthropic.Anthropic()
response = client.messages.create(
    model="claude-opus-5-6",
    max_tokens=1024,
    messages=[{"role": "user", "content": "What's the weather like in San Francisco?"}],
    tools=[weather_tool],
)
print(response.content)
```

The `"strict": True` key is what makes this request use the Claude API's strict tool use feature.